**Q: The `/review` command in Anthropic's knowledge-work engineering plugin only accepts a pull request URL, right?**

No, a PR (pull request) link is one of three ways to give it code. The `/review` command of the engineering plugin in anthropics/knowledge-work-plugins also accepts a pasted diff, or the user can point it to files. With a link, the call looks like this:

```
/review https://github.com/org/repo/pull/123
```

Whichever form the input takes, the command returns a structured code review that covers four things: security, performance, correctness and style.